**Bundle plugins endpoints in the Claude Tag API**

The Bundle plugins endpoints get and update the plugins of a Claude Tag Bundle, which gives Claude tools in Slack. They're part of the beta Claude Tag API for Claude Enterprise organizations, and the API reference places them under `organization/claude_tag/bundles/plugins`. The Python SDK exposes them as `retrieve` and `update`, each taking the Bundle's `capp_` ID. This call reads the list:

```python
client = anthropic.Anthropic()

result = client.beta.organization.claude_tag.bundles.plugins.retrieve(
    "capp_011CZkZjLP1cWxj5EtMmdgbq"
)

for plugin_id in result.plugin_ids:
    print(plugin_id)
```

An update replaces the entire list with the `plugin_ids` that you send.